A platform lead at an online retailer has been asked to choose a foundation for the company's first in-house AI agent, and she would prefer one from a team that has shipped agents itself. One candidate was described by Andrew Qu, Chief of Software at Vercel, the platform developers use to build and deploy web applications and agents. In an interview with Anthropic, Qu said Vercel was releasing a framework for building agents called eve. He said it was based on everything Vercel had learned from building agents and shipping those experiences itself. Skills, the format Anthropic published as an open spec, are one of eve's core pieces. Qu counted them among four things that make up an agent, alongside tools, the initial system instructions and channels.